**Splitting a transparency log entry bundle on newlines gives me garbage. What's the delimiter?**

There is none. An entry bundle from the Access Transparency transparency log (beta, Compliance API, `GET /v1/compliance/transparency_log/tile/entries/{index}`) is binary `application/octet-stream`. It holds consecutive leaf entries, and each one is preceded by its length as a big-endian `uint16`, following the C2SP tlog-tiles specification. Read two bytes, then that many bytes, and repeat:

```python
def split_entries(body: bytes):
    pos = 0
    while pos < len(body):
        size = int.from_bytes(body[pos:pos + 2], "big")
        yield body[pos + 2:pos + 2 + size]
        pos += 2 + size
```

Only the body layout differs from a hash tile. Addressing, the partial form, caching, and errors work identically for both.